`meeting-sdk-bot.md` is a file in the `meeting-sdk/linux` skill of the partner-built Zoom plugin for Claude. It describes a resilient bot with retry logic and covers raw recording orchestration and the handoff to cloud recording. The skill's routing rule tells Claude to start with this file whenever a user asks to build a bot that automatically joins a Zoom meeting and records it.